Running sessions in Claude Tag keep the Bundle instructions that they started with. An Update Bundle request that changes a Bundle's `instructions` field doesn't alter the instructions of a session that is already running. Update Bundle is part of the Claude Tag API, which is in beta and available to Claude Enterprise organizations only.